**I'm a new paralegal gathering facts for a demand letter. What details about our IP will the ip-legal cease-desist skill want to put in it?**

That depends on the kind of right being asserted. The cease-desist skill in the ip-legal plugin of Anthropic's claude-for-legal repository gives a list for each, used in the part of the letter called "The right."

For a trademark, the letter states the registration number, class, first-use date and registration status. A copyright calls for the registration number, title, year and a description of the work. Where the rights are common-law, the letter gives the first-use date, the geographic scope and evidence of acquired distinctiveness.